# Decision Guide: Who Approves What in an MCP Working Group

Community feedback in the Model Context Protocol project reported that it was unclear what a Working Group (WG) could settle alone. SEP-2149, a Final process proposal created 2025-01-15, answers with an explicit authority table in every WG charter. By listing decision types and the approvals each needs, the table lets WGs and community members see what is autonomous and what has to be escalated. Interest Groups are exempt, since their output is recommendations and not binding decisions.

The guide below follows the example table in SEP-2149. Each WG documents its own authority in its charter, so check that charter for a specific group. The SEP is a historical record of the accepted design and does not reflect later changes.

**Is it meeting logistics, scheduling, or the order in which the WG takes up proposals?** The WG Leads decide autonomously.

**Is it triaging or closing a SEP that is in scope?** The WG Leads again act autonomously, but they must document their rationale.

**Is it a technical design question within scope?** WG consensus settles it.

**Does it add to the specification?** Reach WG consensus first, then obtain Core Maintainer approval. Core Maintainer is one of the org-wide roles defined by the MCP Contributor Ladder in SEP-2148.

**Is the spec change breaking or fundamental?** WG consensus and Core Maintainer approval are both needed, and so is wider review.

**Would the group take on responsibilities beyond its current scope?** Scope expansion requires Core Maintainer approval.

**Is someone being approved as a WG Member?** That decision sits with WG Member sponsors.